**Limits that keep skill suggestions out of the way**

Waiting until a task has ended, mentioning each community skill only once ever, and installing nothing are three boundaries on how suggestions reach a user in Anthropic's claude-for-legal repository. Work in progress is not interrupted mid-task, the user is not nagged about a skill already mentioned, and a suggestion stays a suggestion with no installation behind it. These are the stated exclusions of related-skills-surfacer, a skill in the legal-builder-hub plugin.